Three account managers at a print shop each asked their own AI the same thing on Tuesday: what the team had settled on for rush orders. Each pasted in different notes, each got a slightly different answer, and two customers were told conflicting things.

Claude Academy's course "Building effective human-agent teams" treats this duplication as a pitfall of single-player AI, the pattern in which every team member uses AI alone. Repeat answers pile up as several people put the same question to separate AIs, and those answers can differ from one another.

Multiplayer AI, where humans and agents work in a shared space with shared context, changes the pattern. One shared AI agent could answer the rush-order question once, in a place where everyone can see it. The three account managers would then be reading a single answer instead of reconciling three.